Combining the Claude usage and cost of several child organizations does not require one report per child. Three conditions produce a single report: the parent uses Centralized Management, the API key is created at the parent organization level, and the call is made to the Usage and Cost Analytics API, which is in beta. The scope that this key must carry is `read:analytics`.